**I just deleted a Claude Tag Bundle credential over the API. That kills the secret at the service it was for, so nobody can use it anymore, right?**

No, that is a mistaken assumption. The Claude API's beta Delete Bundle Credential endpoint (`DELETE /v1/organizations/claude_tag/bundles/{bundle_id}/credentials/{credential_id}`) does not revoke the secret at the service. Its effect is on Claude Tag's side: the credential and the host access it gave are deleted, and Claude Tag stops sending the credential within about a minute. That timing means sending may not end the instant the call returns. If your goal is for the secret itself to stop working, revoking it at the service is a separate step that this endpoint does not perform for you. The deletion is also permanent.